Break reminders and quiet hours in Claude work independently of the monthly recap, even though the older Settings layout shows a link for them on the recap at Settings > Reflect. A user can set them without ever opening the recap, and turning the recap off does not clear them. Both controls are in beta on the Free, Pro, Max, and Ultra plans.